**A teammate sends the key as the first user message. Is that safer than the system prompt?**

*We use Claude Managed Agents, and his argument is that a message is throwaway while the system prompt sticks around.*

Neither place is safe for a key. API keys put in the system prompt or in user messages persist in the session's event history, so the message is not throwaway. Don't use either as a workaround.

Store the key in a vault instead. Vaulted credentials are never placed in the sandbox and are injected after a request leaves it. Where vault credentials don't fit, such as `environment_variable` credentials on self-hosted sandboxes, register a custom tool so that your own orchestrator holds the key and makes the call.